**What to have ready before coding with Claude in a terminal**

A developer who wants Claude to explore a codebase and change code from the command line should first check for access. That can be a Claude Console account, a supported cloud provider, or a Claude plan, provided the plan includes Claude Code. The developer also needs a code project and a terminal or command prompt to type in. With those in place, the tool to install is the Claude Code CLI.